**Do I have to build a bundle first, before connecting our Google Cloud identity to Claude Tag?**

There's no need to prepare one in advance. Every connect dialog under Claude Tag's **Federated agent access** page puts the new connection in a bundle, and you can either choose an existing bundle or create one right in that dialog. This holds for a gateway, an AWS role, a Google Cloud identity, and an authorization server.

A bundle holds the connection and controls the places in Slack where Claude uses it. After you connect the system, choose where the connection applies. A bundle created in the dialog applies nowhere until you pick places for it.